**Twenty-four tools with one prefix**

Twenty-four tools, each named with the prefix `fetch_`, span payments (three tools), orders (three), payment links (two), QR codes (five), refunds (four), settlements (five) and payouts (two). The list opens with `fetch_payment` and closes with `fetch_all_payouts`. This is the tool list shown for the Razorpay plugin in the Claude marketplace on claude.com.